**Path parameters `org_uuid` and `role_id`**

`org_uuid` and `role_id` are the two path parameters of the Claude API's List Compliance Role Permissions endpoint, and both are strings. `org_uuid` carries the UUID of the organization. `role_id` carries the ID of the role whose permissions are being listed, and it is a tagged ID such as `rbac_role_abc123`. The two values are written into the URL itself:

```
GET /v1/compliance/organizations/{org_uuid}/roles/{role_id}/permissions
```